**My agent's prompt has grown to hundreds of lines. Any worked example of breaking one up?**

Look at *Compose Multi-Agent Systems with Skills and MCP*, a Code with Claude workshop kept in `agent-decomposition/` of Anthropic's anthropics/cwc-workshops repository. Its starting point is an inventory agent whose prompt runs to 400 lines. The workshop decomposes that agent into three kinds of pieces on Claude Managed Agents: skills, code execution and `callable_agents`. Evals verify each step of the decomposition as it proceeds. The materials come from an Anthropic-run workshop and are not maintained.